**What kinds of jobs are Claude skills good for? Concrete examples, please.**

Repeatable workflows. In Anthropic's "Complete Guide to Building Skills for Claude," where a skill means a folder of instructions that teaches Claude a task, skills are described as powerful when you do the same kind of work again and again. The guide gives four examples. One is turning specs into frontend designs. Another is running research with a consistent methodology. A third is writing documents that follow your team's style guide, and the last is orchestrating processes with multiple steps.